**Pointing a Claude Code plugin at several component folders**

A plugin author who keeps subagent definitions in two folders can list both in an array, written as `"agents": ["./agents", "./specialized-agents"]`. A single location can be a plain string, such as `"commands": "./custom-commands"`. In either form the path begins with `./` and is read relative to the root of the plugin, and an absolute path is not permitted. These constraints are the path rules for custom component paths in `.claude-plugin/plugin.json`, as given by the `plugin-structure` skill in the plugin-dev plugin for Claude Code.